**`telemetry/types/index.d.ts`**

`telemetry/types/index.d.ts` is the noun contract of the `telemetry` mod that ships inside Claude Code. A mod is a plugin whose behaviour lives in a hooks module, and its noun contract is the declaration file holding the types of a noun it adds to the `$` object that hooks receive. This file exports `Telemetry`, `TelemetryLogEntry`, `TelemetryMarkEntry` and further types, each named for the noun. It also declares `$.telemetry`, the noun that those types make up.